**Native Windows support in Claude Code**

Native Windows support was added to Claude Code in version 1.0.51 on July 11, 2025, and it required Git for Windows. Keyboard mode switching on Windows changed over the next two weeks. Version 1.0.54 (July 19, 2025) assigned it to alt + m and made plan mode render properly. Version 1.0.56 (July 23, 2025) enabled shift+tab for mode switching, but only on versions of Node.js that support terminal VT mode.